# Decision guide: status, toast, log or notify in a Claude Code mod

Four JavaScript calls in the Claude Code mods API show the user text without starting a turn. Choose by where the text should land and how long it should last.

**The value should stay visible.** Use `$.ui.status(text)`. It is a single line under the prompt that begins with `⚠` and the mod's name, and it remains until the mod changes it.

**The news is brief.** Use `$.ui.toast(text)`, which shows the mod's name and disappears after a few seconds. Fullscreen rendering draws a box at the top right, and the classic renderer shows one line at the right under the prompt.

**The transcript should hold a record.** Use `$.ui.log(text)` for a dim line such as `my-mod: build finished`. Claude doesn't read it.

In the VS Code extension, status lines and toasts move above the prompt box, and log lines appear in the conversation.

**The message should appear outside Claude Code.** Use `$.ui.notify(text)`, which sends a notification from the user's terminal in the way their `preferredNotifChannel` setting says. The title is the mod's name unless you pass a non-empty `{ title }`, which is shown exactly as given. The channel isn't the mod's choice, and Claude Code sets no limit on how often a mod notifies, so that setting is the user's only switch.

**The mod needs to know the outcome.** Only `$.ui.notify` answers. When the user's channel wrote the notification to the terminal, it resolves to `{ isSent: true, channel }`, where `channel` is the setting's value, for example `kitty` or `terminal_bell`. Two cautions apply. `terminal_bell` only rings the bell, showing neither text nor title. And because a terminal doesn't report whether it displayed anything, `isSent: true` confirms sending, not that the user saw it.